Instructions describe a format, and solved cases illustrate it. Anthropic's example ticket routing prompt gives Claude both in order to make labels more accurate and output more consistent. It first works through one request about a fiber internet installer, then adds "a few more examples" numbered up to 9 after an `<examples>` tag. Every one shows a customer message in `<request>` tags along with the expected `<summary>` and `<intent>`. The technique is called few-shot prompting.